**Does rerunning MCP tunnel setup replace the CA in `data/`?**

An existing certificate authority (CA) in `data/` survives a rerun of setup on a Docker Compose install of a Claude Enterprise MCP tunnel. That directory is where setup puts its CA and the proxy's server certificate. When you correct a domain or ID and hold a setup token for the correct tunnel, look for `init completed successfully` at the end of the log. The command, run in the deployment directory, prompts for the token and passes it as `API_TOKEN`:

```bash
(
  printf 'Setup token: '; read -rs API_TOKEN; echo
  export API_TOKEN
  docker compose run --rm -T -e API_TOKEN setup </dev/null
)
```